The Taokeh connector handles writing through drafts. When a user hands Claude a receipt or a supplier bill, Claude files a pending draft in Taokeh, the accounting software for Malaysian small businesses. Someone in the company then checks that draft against the original document and approves it in Taokeh. Only that approval posts it.